While clearing storage for vacation photos, Mei deleted the Claude app from her iPhone. Later she remembered that she had subscribed to Claude Pro through that app and never cancelled. Her brother did the same thing on his Android phone.

Both can unsubscribe without the app. Someone who subscribed to Pro, Max, or Ultra through Claude for iOS and has already removed it can follow Apple's App Store instructions, "If you want to cancel a subscription from Apple" (support.apple.com/en-us/118428). A person who subscribed through Claude for Android and removed that app can follow the Play Store instructions, "Cancel, pause, or change a subscription on Google Play." Mei uses the Apple page and her brother uses the Google Play one. To avoid a charge for the next billing period, each must cancel at least 24 hours before the next billing date.